The setting `CMA_SANDBOX_MAX_IDLE` is the input for timing one step of a Docker Compose rollback of self-hosted Claude Managed Agents. Take its value from the new release's `.env`, add 1 minute, and wait that long so that idle sandboxes save their memory store files. With defaults, the total comes to 2 minutes. Only after this wait do you run `docker compose stop sandbox` in the new Compose directory.